An online tutoring company is writing one internal guideline for all of its backend teams: every homework-help agent must limit how many tool rounds it can go through. The draft gives a single setting name, and the Go and Java teams reply that they can't find it as written.

The setting is the optional iteration cap of the Claude SDK's tool runner, a beta helper that loops through Claude's tool calls automatically. It is named `max_iterations`, and several SDKs spell it their own way:

- C# and PHP: `maxIterations`
- Java: `.maxIterations()`
- Go: `MaxIterations`

The guideline should list each spelling. When the cap is set, the runner stops on reaching it. When it is left out, the runner continues until Claude returns a message with no tool use, or until the code leaves the loop with `break`.